The "undecided" label in a measured latency search marks a configuration (one combination of model, effort and thinking) whose quality could not be called. The search weighs latency changes to a Claude API workload on an eval. When a point estimate sits within the noise of the quality bar, on either side, the configuration is neither accepted nor rejected until it has had another pass. If the estimate is still inside the noise afterwards, the report lists it as undecided, not as a pass or a fail.